**Briefing: spend, usage and outcomes in a Managed Agents session**

Four objects in the beta Sessions API for Managed Agents deal with limiting or measuring a session. One sets a limit, two report usage, and one records evaluation state.

*The limit.* `BetaManagedAgentsBudgetLimit` is a hard spend ceiling. It compares the session's tracked list cost with `max_list_cost`, and once the tracked cost reaches that value, the session stops issuing new model requests. A Managed Agents budget's amount is expressed in cents, so "500" means $5.

*Cache usage.* `BetaManagedAgentsCacheCreationUsage` reports token usage for prompt-cache creation. Its figures are broken down by cache lifetime. It concerns creating cache entries; cache reads are a different matter, and their price differs by model, so no single figure applies to all models.

*Tool usage.* `BetaManagedAgentsServerToolUsage` counts invocations of server-executed tools. The count is cumulative and is broken down by tool. The two usage objects therefore differ in both unit and grouping: tokens by cache lifetime in one, invocations by tool in the other.

*Outcomes.* `BetaManagedAgentsOutcomeEvaluationResource` is about results, not consumption. An outcome is defined by means of a `define_outcome` event, and this object holds the evaluation state for a single such outcome.

Of the four, the budget limit is the one described as changing what a session does, by ending new model requests at the ceiling. The others describe tokens, tool calls and evaluation state.